Kofi maintains an older booking assistant for a chain of dance studios. Customers often leave out details such as the day or the class size. He recalls that one Claude model used to ask follow-up questions while another filled in the blanks, and he wants to know which was which.

A reference answer in the evaluation of the Claude Cookbook guide "Retrieval augmented generation" (July 2, 2024) drew that line for the Claude 3-era Opus and Sonnet models. Opus was more likely to ask the user for missing information. Sonnet tended to infer reasonable values on its own.

Among those models, Opus fit a flow where Kofi preferred a clarifying question, and Sonnet fit one where a sensible guess was acceptable. Both were tendencies rather than guarantees, and the comparison describes that older generation, so it does not establish how current models behave.